**Sending a notebook cell and its error to Claude Code in VS Code**

When a notebook cell throws an error in VS Code, the Claude Code extension can carry the cell into a prompt for you. A single command fills the prompt box with the cell, whatever text output or error it produced, and an @-mention pointing to the notebook. That command is Add Cell to Chat. You need extension v2.1.331 or newer to use it, and no shortcut key is assigned to it.